# How to remove a member from an organization with the Claude API

The Claude API's Remove User endpoint takes one member out of the organization. It is an HTTP `DELETE` request sent to `/v1/organizations/users/{user_id}`.

**Step 1: Have the user's ID ready.** The endpoint has a single path parameter, `user_id`. It is a string holding the ID of the User being removed, and it forms the last segment of the URL. In the command below, the shell variable `$USER_ID` supplies it.

**Step 2: Send the request.** With the API key stored in `$ANTHROPIC_API_KEY`, a curl call looks like this:

```bash
curl https://api.anthropic.com/v1/organizations/users/$USER_ID \
    -X DELETE \
    -H 'anthropic-version: 2026-10-21' \
    -H "Authorization: Bearer $ANTHROPIC_API_KEY"
```

The `-X DELETE` flag sets the method, and the key travels in the `Authorization` header as a bearer token.

**Step 3: Read the confirmation.** A successful removal returns status 200 with a small JSON object. For a user whose ID is `user_01WxYzAbCdEfGhJkMnPqRsTu`, the body reads:

```json
{
  "id": "user_01WxYzAbCdEfGhJkMnPqRsTu",
  "type": "user_deleted",
  "user_id": "user_01WxYzAbCdEfGhJkMnPqRsTu"
}
```

Three fields come back. The `type` field names the deleted object type, which for Users is always `"user_deleted"`. The `user_id` field identifies the removed user. The third field, `id`, repeats that same ID and is deprecated, so code that records who was removed should take the value from `user_id`.